**Settings Warning in Claude Code**

A Settings Warning is the report Claude Code gives when only individual entries in a settings file fail. Two typical causes are a malformed permission rule and an unknown hook event name. Claude Code skips the failing values, and everything else in the file stays in effect. This differs from a Settings Error, which covers a user, project, or local file with invalid JSON or a value the schema rejects. Run `claude doctor` for the details of what was skipped.